Memories in a Claude Managed Agents memory store (public beta) are text files with slash-separated paths, so a store can be listed hierarchically as a tree with directory-like nodes. A developer who wants to limit how far a listing walks into that tree has a parameter for it. On the Python SDK method `client.beta.memory_stores.memories.list`, the bound on the tree walk is set with `depth`.